A Zoom App is a web application that runs inside the Zoom client's embedded browser. That definition comes from the Zoom Apps architecture reference in the partner-built Zoom plugin, which lives in Anthropic's knowledge-work-plugins GitHub repository. The reference splits every such app into two parts. The frontend is the web app that Zoom loads, made of HTML, CSS and JavaScript together with the `@zoom/appssdk` package. The backend is the developer's own server, and it handles OAuth, REST API calls and business logic.